**Upload skill in claude.ai and the Claude desktop app**

**Upload skill** adds a custom skill to your Claude account. To reach and use it:

1. In claude.ai, open claude.ai/customize/skills/yours. In the desktop app, select **Customize** in the sidebar, then **Skills**, or select **Plugins** if the sidebar shows that instead.
2. Select **Add**, then **Upload skill**. Choose **Upload plugin** if the menu lacks **Upload skill**.
3. Drop in the file or browse for it.
4. Select **Upload** if that button appears.

On the **Plugins** page, **Upload skill** begins uploading as soon as the file is added.